The database behind a language-tutoring app keeps growing, although its developer archives every finished lesson and expected old ones to expire. In self-hosted Claude Managed Agents, where you run the server and its database, sessions and their history stay in the database until you delete them. The server doesn't delete a session because of its age, whether it is archived or not.

To clear old lessons, he needs his own cleanup job that deletes sessions through the API. Each delete removes the session and its history from the database, though the server keeps the session's ID.

The job should expect occasional refusals, because the server can refuse the delete while a session is running. It can leave those sessions for a later pass, once they are no longer running.